**Will moving from ES256 to RS256 break existing Sign in with Claude users?**

*We key accounts on the ID token's `sub` claim and hold refresh tokens for many users. Before I change the signing algorithm in the Claude Console, do I need to plan for new IDs or reissued refresh tokens?*

Neither is needed. With Sign in with Claude (beta), switching the ID token signing algorithm leaves `sub` unchanged and doesn't revoke refresh tokens.

The switch does cover refreshes as well as sign-ins, so any code that verifies ID tokens from a refresh must handle the new algorithm too. It takes effect within 2 minutes, and tokens might use either ES256 or RS256 until then, so accept both in that period if you can.